Runner and session tokens, which the Anthropic API accepts directly, still reach the self-hosted Agent Proxy for Claude Code even when it is set to refuse secrets from an organization's settings. Secret references survive as well: a credential that holds only `secret:<id>` and takes its value from the proxy's secrets file keeps functioning. What the proxy turns away on its own side are saved secrets, header values from bundle rules, OAuth sign-in tokens, and tokens made from saved private or service account keys. This is how it behaves when `SELF_HOSTED_AGENT_PROXY_ACCEPT_INLINE_SECRETS` is `false`.